**Q: Demand letter approved. Delivery and follow-up steps per `/demand-draft`?**

Anthropic's litigation-legal plugin covers these in the checklist that `/demand-draft` writes; the skill drafts only, and you do the sending. Under send mechanics, you execute delivery by certified mail, email or both, keep proof of delivery (certified receipt, email read-receipt or courier confirmation), and send copies per the distribution list.

After sending, calendar the compliance deadline and set an escalation plan, with a next step and date, in case there is no response. Calendar a follow-up check-in too, typically the deadline plus 2 business days. The checklist also records whether a matter was created in `_log.yaml`.